**`curl -N` against the Managed Agents event stream**

`curl -N https://api.anthropic.com/v1/sessions/$SESSION_ID/events/stream` opens a server-sent events (SSE) stream of what happens in a Claude Managed Agents session. The call uses the common Managed Agents headers: the JSON content type, the API key, the API version `2026-10-21`, and the beta header `managed-agents-2026-04-01`. Collecting them in a bash array keeps the command short.

```bash
HEADERS=(
  -H "Content-Type: application/json"
  -H "x-api-key: $ANTHROPIC_API_KEY"
  -H "anthropic-version: 2026-10-21"
  -H "anthropic-beta: managed-agents-2026-04-01"
)

curl -N https://api.anthropic.com/v1/sessions/$SESSION_ID/events/stream \
  "${HEADERS[@]}"
```